Someone on a commercial Claude team who does not want their location used to improve web search can make that change personally. Each team member can turn off the use of their individual location data for product features in their own settings. One use stays active afterward: Anthropic still infers a country/region-level location for security and anti-abuse, and that cannot be switched off.